To search, list or create Readwise highlights from Claude, the tools are `readwise_search_highlights`, `readwise_list_highlights` and `readwise_create_highlights`. Changing a highlight goes through `readwise_update_highlight`, removing one through `readwise_delete_highlight`, and fetching the daily review through `readwise_get_daily_review`. These six make up the `readwise_` group of tools in the Readwise plugin listed in the Claude marketplace.